`client.beta.organization.rbac_groups.update` renames a Claude Enterprise group from the Python SDK. Despite its general-sounding name, the method and its Admin API endpoint, `POST /v1/organizations/rbac_groups/{rbac_group_id}`, can change `name` and nothing else. The Enterprise Admin API key must hold the `write:rbac_groups` scope. Groups with `source_type: "scim"` are owned by your identity provider, so an attempt to rename one returns 400.

```python
import anthropic

client = anthropic.Anthropic()

group = client.beta.organization.rbac_groups.update(
    "rbac_group_01UvWxYzAbCdEfGhIjKlMn", name="Platform Engineering"
)

print(f"name: {group.name}")
```